# Decision guide: resource or resource template on an MCP server

Authors of a Model Context Protocol (MCP) server built on specification version 2026-07-28 can describe their data in two ways.

**Choose a resource when one URI identifies the item.** A resource definition includes `uri`, its unique identifier, and `name`. You may add `title` (a human-readable display name), `description`, `icons` (an array for user interfaces), `mimeType`, `annotations` and `size`, which is measured in bytes.

**Choose a resource template when the URI has a parameter.** Templates expose parameterized resources through RFC 6570 URI templates. A server that offers access to files in a project directory could publish `file:///{path}`, and the arguments may be auto-completed through the MCP completion API. A template definition includes `uriTemplate` and `name`, with `title`, `description`, `icons`, `mimeType` and `annotations` as options.

| Question | Resource | Resource template |
|---|---|---|
| Address field | `uri` | `uriTemplate` |
| `size` listed as a field | Yes, optional | No |
| `mimeType` | Optional | Optional, only if every matching resource has the same type |

A template that matches resources of different types should therefore go without a `mimeType`.

**Then decide whether to announce list changes.** The set of available resources may change over time. A server can declare the optional `listChanged` feature in its `resources` capability. Once it has, it SHOULD send `notifications/resources/list_changed` whenever the list of available resources changes. The recipients are the clients that have opened a `subscriptions/listen` stream with `resourcesListChanged: true`.